Exploring a data source and putting its data on a Felt map is handled by six tools. Going by their names, three are for looking around: `browse_data_sources`, `browse_data_source_tables` and `inspect_data_source_table_columns`. One gets tabular data, `get_tabular_data_from_data_source`, and two bring data into maps or layers, `add_data_source_table_to_map` and `create_layer_from_data_source`. Together they are the data source tools of the Felt Maps plugin on the Claude marketplace.